Members of a hiking club paste trail-report links into the club's chat assistant and ask whether a route is muddy. The volunteer who runs it has left link reading switched off, fearing a fee for every page opened.

On the Claude API, the web fetch tool handles this job at no additional cost. The only charge is the standard token cost of the fetched content that becomes part of the conversation context, billed at the rates of the model in use. Web search works differently: it costs $10 USD per 1,000 searches on top of tokens. Because the members already supply the addresses, web fetch covers their need without any per-use fee. The volunteer's budget depends on how much page text enters the conversation, since an average 10 kB webpage is about 2,500 tokens.